For the most capability-sensitive jobs, the advice is `xhigh` on Claude Fable 5 and either `xhigh` or `max` on Claude Fable 5.1, a model that accepts all five levels. For routine jobs, both can run at `low` or `medium`, though Claude Fable 5.1 should go down (for routine or latency-sensitive work) only after evals confirm quality. Between these cases lies `high`, the default and starting point of each. The Messages API parameter that takes these levels is effort, written `output_config.effort`.